Every few minutes, a craft brewery's tank monitor produces a reading, and the developer appends each one to the conversation as news about a long fermentation check that Claude started. When two readings pile up before the next request, it fails.

The Claude Messages API requires a response from Claude between any two results for the same async tool call. Otherwise it returns a 400 `invalid_request_error` containing `each tool_use must have a single result`. Two progress updates in a row (later results with `status: "running"`) trigger it.

A less visible trigger is a response left out of `messages`, because it was empty or because `max_tokens` cut it off. The results on either side then have nothing from Claude between them.

For the brewery's two progress updates, replace them with one block that has both readings and the newer result's `status`.